**`type` in toolset entries: optional going in, always present coming out**

`type` can be omitted from a `configs` entry of the Claude Managed Agents (beta) toolset, because the server infers it from `name`. Responses always include it. A request whose entries set only `name`, `enabled` and `permission_policy` is valid with or without `type`, so this is accepted:

```json
{
  "type": "agent_toolset_20260401",
  "configs": [
    { "name": "web_search", "enabled": false }
  ]
}
```

The SDKs' per-tool typing does not alter the JSON that an entry serializes to. C# and Go spell the fields `Type` and `Name`.